**Tempted to jump straight to a smaller Claude model?**

A token profile shows that most spend goes to thinking and tool calls, and eval scores sit comfortably above the quality bar. Switching tiers is the last of three moves for this Claude API workload. Before it come a lower `effort` setting and a look for a newer model within the tier already in use. Once the tier does drop, `effort` is swept afresh across its settings on that model. Because capability is what pays for these savings, each single-notch change gets measured on the eval before the next one is tried.